**`rows` and `columns` in `$.ui.open` (Claude Code mods)**

`rows` and `columns` are the size requests a Claude Code mod can pass to `$.ui.open` when it opens a pane. `rows` is the height to ask for when the pane sits above the prompt, and it defaults to a third of the space. `columns` is the width to ask for when the pane sits beside the transcript, capped at 45% of the terminal's width, and a width the user set by resizing takes its place. The VS Code extension ignores both fields and sizes the pane itself.

```javascript
await $.ui.open({ id: 'hello-tabs', rows: 10, columns: 40 })
```